Max output for Claude Sonnet 5 has two values, depending on the API in use. The synchronous Messages API caps a response at 128K tokens. The Message Batches API allows up to 300K tokens, but that higher limit is a beta and requires the `output-300k-2026-03-24` beta header. The 300K figure applies to the Message Batches API, not to synchronous calls.